A student on a hackathon team has installed Zoom's library for in-client apps and is staring at an empty file. She wants her app to share itself, read meeting and user details, and open links, but she does not know what the first call should be.

A Zoom App initializes the Zoom Apps SDK by awaiting `zoomSdk.config()`, which takes a `capabilities` array and a `version`. The quick start in the zoom-apps-sdk skill, from the Zoom plugin of Anthropic's knowledge-work-plugins repository, requests the four capabilities that match her goals:

```javascript
const configResponse = await zoomSdk.config({
  capabilities: [
    'shareApp',
    'getMeetingContext',
    'getUserContext',
    'openUrl'
  ],
  version: '0.16'
});
```

Capabilities require matching OAuth scopes enabled in the Zoom Marketplace, and all four of these need `zoomapp:inmeeting`. The skill warns that with a missing scope, a capability fails silently or throws an error.